A chess coaching app adds "Answer briefly." as a system prompt once a player reaches a third question. The developer wants to predict how the Claude API treats the reasoning from the first two answers.

Adding a `system` prompt changes the content before those thinking blocks, so they fail the prefix check of preserved thinking. Take a session on `claude-opus-5-6` with adaptive thinking, the beta header `thinking-binding-controls-2026-08-01`, and `thinking.block_binding.prefix_mismatch_behavior` set to `"drop_block"`. The first two responses have no `input_transformations` entries. If the model thought on both turns, the third lists two, shown here as type, path, and reason:

```text
thinking_dropped messages.1.content.0 prefix_binding_mismatch
thinking_dropped messages.3.content.0 prefix_binding_mismatch
```

Fewer entries can appear when `claude-opus-5-6` skips thinking on a turn. Swapping `"drop_block"` for `"error"` changes the outcome: the third request is rejected with the 400 error "The block is bound to a different conversation."